**Where is the tuning guidance for browser executors?**

*We shipped a computer use agent last year, with delays between actions, validation and logs. Starting a browser agent now. Throw those habits out?*

Keep them. An executor, meaning your code that carries out Claude's tool calls, needs the same practices for the browser use tool (`browser_toolset_20260801`) as for the computer use tool. Three areas of Anthropic's computer use guidance apply directly:

- optimizing model performance with prompting
- managing screenshot history
- implementation best practices, namely action delays, action validation and logging

So the waits, the checks on each action and the logs from your desktop agent all have a place in the browser version, and the computer use tool's guidance on those topics is the reference to follow.